**Routing Claude Code traffic through LiteLLM or another proxy**

A company that sends traffic through a proxy such as LiteLLM can still use Claude Code, and the trouble that commonly comes up stems from restricted environments limiting ports. Before adopting a particular proxy, confirm that it meets the one stated requirement for Claude Code's corporate proxy support, which is compatibility with the Anthropic API spec.